**Q: I heard that in Claude Code I can change effort for just the session I'm in, the same way I can with the model. True?**

Yes. Claude Code 2.1.257 added the `s` key in `/effort`, which changes effort for the current session only and matches how `/model` works. The release made two related changes around a new model's default-effort hold. The `--effort` flag now lifts that hold for that session only, where it previously lifted it permanently. Also, an effort level picked on claude.ai for a Remote Control session now applies during the hold.